**Q: My parser throws when an MCP event payload has no `cursor` key at all. Isn't the server required to send at least `null`?**

The fix belongs in your parser. In the MCP Events extension (SEP-3415, created 2026-10-05), `cursor` is optional and nullable everywhere it appears: requests, responses and delivered payloads. An absent field MUST be treated identically to an explicit `cursor: null`. A sender MAY omit it, and a receiver MUST NOT fail because it is missing.

The rule holds in both directions. An emit-only server with no replay history can simply never emit the field. A client with nothing persisted can leave it out on subscribe or poll. Both remain conformant.